An IP address is what Claude uses to estimate where a logged-in device or browser is. A user who reviews their logins under Settings > Account should therefore read the place shown for each one as an approximation. This IP-based estimate is displayed in the "Location" field of each entry in the Active sessions list.